**My understanding is that perfect tender gives way to a "substantial impairment" test for installment contracts. Is that how the claim-chart skill handles it?**

Yes. According to the claim-chart skill in Anthropic's claude-for-legal repository, installment contracts fall under U.C.C. § 2-612. There, "substantial impairment of the value of the installment" replaces the perfect-tender rule. A breach in the aggregate has its own test, which requires "substantial impairment of the value of the whole contract." The skill contrasts this with the baseline it would otherwise use, which is common-law breach or the single-delivery breach framework of U.C.C. § 2-711. It describes the § 2-612 analysis as materially different from single-delivery breach.